**Fields on the bound and unbound events**

`ccr_agent_proxy_profile_bound` marks a Claude Tag Bundle being attached, and `ccr_agent_proxy_profile_unbound` marks one being detached. On both Activity Feed events, `scope_id` holds the agent ID of the Slack channel or workspace, and `profile_id` holds the Bundle's `id`. An attachment made with the Claude Tag API (beta, for Claude Enterprise organizations) records only `ccr_agent_proxy_profile_bound`.